`session.transcript.claudeServerToolActivities` lists all server tool calls made in a conversation that uses the beta Claude for Foundation Models Swift package. Server tools are web search, web fetch and code execution, run by Anthropic. Each list item is a `ClaudeServerToolActivity`, whose `content` describes the call. For a web search, that includes the `query` and, once they arrive, the search results.